**Do I have to set up a Claude Managed Agents session before I can use message threads? Both seem to talk about "threads."**

No, they only share a word. Session threads live inside a Managed Agents session and are a separate feature with their own endpoints. Message threads (beta) exist only on the Messages API: you add a `thread` field to `POST /v1/messages` along with the `message-threads-2026-08-12` beta header, and no session is involved.

Don't expect management calls for message threads either. The API offers no way to list one, read one back or delete one. A message thread expires 5 minutes after its last request, and your application keeps the lasting copy of the conversation.